**Q: My coworker says models like Claude exist purely because computers got faster. That sounds too simple to me, but I couldn't argue back. Is she right?**

She has one piece of the answer. Powerful computing did help make large language models (LLMs) like Claude possible, but two other ingredients mattered too. One is algorithmic breakthroughs, with the transformer architecture as an example. The other is vast training datasets. So the fuller account names three things: advances in algorithms, very large amounts of training data, and powerful computing. Crediting hardware alone leaves out two of the three. The "Generative AI fundamentals" lesson in Claude Academy's AI Fluency Framework Foundations course traces this technological journey in its video.